An operations analyst, Mei, has to show her colleagues that very different customer messages can reach different experts without someone forwarding them by hand. She wants a small demonstration that she can point to.

The Claude Cookbook notebook "Basic workflows" (December 19, 2024) has one: its routing example, in which an LLM call selects a specialist prompt based on the content of each input. The Python code loops over three test tickets and calls `route(ticket, support_routes)` on each. In the recorded run, every ticket reached a different specialist. John's login problem went to "account", Sarah's unexpected $49.99 card charge went to "billing", and Mike's bulk data export question went to "technical".

The fourth route, "product", was not selected for any of the three, so that run contains no product specialist reply. Mei should also mention that the code demonstrates the concept and is not production code.